The `Authorization` header carries the credential in the Claude API reference example for Add RBAC Group Member, the beta endpoint that adds a User to an RBAC Group in Claude Enterprise organizations. The API key is sent as a bearer token, meaning that the word `Bearer` precedes the key:

```bash
-H "Authorization: Bearer $ANTHROPIC_API_KEY"
```

Here `$ANTHROPIC_API_KEY` is the shell variable that holds the API key.